An eval runner written only for today's baseline tends to need rework once a second variant of the Claude app appears. The needed pieces include a failure sidecar, a harness-integrity gate, a served-model assertion, a wall-clock ceiling for each case, backoff with jitter, a `_state.json` treated as read-only, handling for frozen pairwise references, and filenames that carry the rep number and allow resuming. Getting all of them up front, so that `v2` is a single flag, is the case for starting from the Claude API skill's `runner-scaffold.mjs`.